A team lead at a publishing house must explain to her editors why the archive assistant ranks some passages above others when they search for an exact title code. She needs a plain account of what happens to a query.

The assistant's exact-term search uses BM25, a lexical search algorithm for retrieval-augmented generation (RAG) pipelines, which retrieve document chunks for Claude to answer from. Anthropic's Claude with Google Cloud's Vertex AI course describes four steps:

1. Tokenize the query: break the question into individual terms.
2. Count term frequency: see how often each term appears across all documents.
3. Weight terms by rarity: terms used less frequently get higher importance scores.
4. Find best matches: return chunks that contain more instances of the higher-weighted terms.

A title code that is rare in the archive therefore gets high importance, and passages containing it rise.